**Exit code 1 when resuming an ended Claude Code session**

A script that resumes a Claude Code session with `-p` (non-interactive mode) gets an error and exit code 1 if Claude had already ended that session. The failing code keeps the script from mistaking the ended run for a successful one. Resuming doesn't lift the lock on an ended session, since Claude Code stored the ending in the transcript, where the history also remains intact. Endings of this kind come from the `EndConversation` tool.